**Scrolling does nothing in one app my Claude agent controls. Workaround?**

Try the keyboard. With Claude's computer use tool, some applications don't react to the scroll action, and keyboard alternatives such as Page Down can help there.

The scroll action itself takes a direction and an amount. The four directions are up, down, left, and right, so it covers horizontal movement as well as vertical. Even so, scrolling reliability is a known limitation of computer use. If a scroll request leaves the view unchanged in that application, pressing Page Down is another way to move through the content.